On a Mac where Claude Code came from the native installer, a background session's host process normally runs from `~/.local/share/claude/ClaudeCode.app`. You can make it run from the installed binary, at the cost that macOS may repeat permission requests such as folder access, including after each update. The switch is `CLAUDE_CODE_DISABLE_BG_STABLE_PATH` with the value `1`, in v2.1.295 or later. The shell is the wrong place for it; use a managed settings file, an MDM policy, or the `env` block of user settings, as in `~/.claude/settings.json`:

```json
{
  "env": {
    "CLAUDE_CODE_DISABLE_BG_STABLE_PATH": "1"
  }
}
```